**`timeout_error` isn't limited to status 504**

The Claude API's `timeout_error` means a request timed out during processing. Its listed status is 504, yet the type appears with other statuses as well. For instance, a request that hits the server's time limit before any response has started can come back as a 500 carrying `timeout_error`. For Messages API requests that run long, switch to the streaming Messages API.